**Which `version` wins when a plugin's manifest and marketplace entry both set one?**

The manifest's value wins. Claude Code consults the marketplace entry's `version` only if the plugin's manifest has none, and it falls back to a value derived from the source type only if both are absent. This precedence of manifest, then entry, then source type is how Claude Code computes a plugin's version in marketplaces added by source. It covers all source types apart from `command`, which has its own hash-based rule.